**Q: People say they've asked for more Claude usage. As an admin, where do those requests land and how do I approve them?**

On seat-based Enterprise plans, Admins and Owners find them in Organization settings > Usage. Click "Review requests" to open a list showing each requester, their current seat, and the time they asked for more usage. To approve one, click "Increase limit" next to it.

These requests come from members who hit their included usage limit and clicked "Request usage credits", asking for a seat tier increase or for usage credits. Admins and higher roles also get a daily email listing all of the organization's outstanding requests.